**Evidence for a skeptical finance lead**

Daniel approves engineering spend at a startup. A developer proposed splitting their research agent into one expensive planner and several cheap readers, and Daniel suspects any saving comes from checking less.

The Claude Cookbook notebook on the orchestrator pattern for Claude Managed Agents (beta), published July 2, 2026, tested that concern with a control. It ran the two-model team against one frontier agent that had the same tools, was held to the same verification standard and answered the same question, then compared real bills and wall-clock time.

On the authors' runs, both arms read about the same amount, and 84-98% of the team's input tokens were billed at the worker rate. Those runs were made before the notebook moved to the `multiagent_20261001` type. Daniel's developer can run both arms from the notebook to get their own bills.